**Reference card: four names to know before extending the Python async tool loop**

On the Claude Messages API, an application makes a slow tool call async by answering it with a `tool_result` whose `status` is `"running"` and sending the outcome later. Claude can call the `wait` tool in the meantime, and the application holds that call, meaning it leaves the call unanswered until a result is ready. The sample Python loop for this feature is based on the docs tutorial "Build an async tool loop". Four of its names each carry an assumption that matters when the loop is extended.

`take_finished` waits for results and collects them. It notices only calls that have finished. Progress updates, which report new output from a call that is still running, need a version that picks up that output too.

`add_results` puts tool results into `messages` by rebuilding the last message. It assumes that the message contains nothing except results, which holds because the program sends one user message, at the start. For progress updates, it has to follow the rules for a response that is left out of `messages`. It also needs some way other than `status` to tell a call's first running result from an update, since the two share the same value.

`add_response` stores Claude's response. The loop stores a response only once each of its calls has a result.

`last_results` is declared like this:

```python
last_results: dict[str, ToolResultBlockParam] = {}  # by tool_use id: the results in the last message while no response from Claude follows it
```

During a hold, the response that called `wait` is still unstored, so this dictionary contains the results from before that response. Any decision to skip a progress update therefore belongs after `add_response`.